# Design note: what decides whether the Claude apps gateway tries an upstream

The Claude apps gateway walks its `upstreams` list (the model providers in `gateway.yaml`) in order. Three settings can take an entry out of that walk for a given request, and one of them applies only to custom models.

**The `upstream_model:` map.** Inside a `models:` entry, this map assigns a model ID to each upstream, keyed on the upstream's `name:`:

```yaml
models:
  - id: claude-opus-4-8
    label: Claude Opus 4.8
    upstream_model:
      bedrock-pt: arn:aws:bedrock:us-east-1:111111111111:provisioned-model/abcdef
      bedrock-od: us.anthropic.claude-opus-4-8
      anthropic-fallback: claude-opus-4-8
```

Leaving an upstream out of the map has two possible meanings:

- With a custom `id`, one that isn't a built-in Claude model, the absent upstream is skipped.
- With a built-in model, an upstream that has no `models` or `groups` list is still tried in its turn, and the gateway falls back to the provider's default ID. For a built-in model the provider has a default ID for, the map selects the ID that is sent and cannot exclude the upstream.

**A `models` list on the upstream.** This restricts the upstream by model: it is tried only for the models listed. A `mantle` upstream is required to have this list.

**A `groups` list on the upstream.** This restricts the upstream by person: only developers in the listed identity provider (IdP) groups reach it, which is how each team gets its own upstream. It requires Claude Code v2.1.314 or later on every gateway replica.

To keep such a built-in model away from an upstream, give that upstream a `models` list that leaves the model out, because deleting its line from `upstream_model:` only switches it to the default ID.